Having finished typing out `client.py`, a bootcamp student named Malik runs it with nothing after the file name. He sees only a usage line: `Usage: uv run client.py <server_command> [args...]`.

The Python client from the Model Context Protocol (MCP) "Build an MCP client" tutorial (Python 3.11 or higher, Python MCP SDK 2.4.0 or higher) needs to be told how to start a server. Malik passes the whole start command as arguments:

```bash
uv run client.py uv --directory /path/to/server run server.py # Python server
uv run client.py node /path/to/build/index.js # Node.js server
```

The client then starts the server and connects to it, lists the available tools, and opens an interactive chat session. In that session he can enter queries, see tool executions and get responses from Claude. The chat step requires `ANTHROPIC_API_KEY` to be set.